Finding out which Claude model a Managed Agents agent on Amazon Bedrock uses means reading a nested object in the retrieved agent. In the example response of the beta Get Agent (Amazon Bedrock) endpoint of the Claude API, the identifier `us.anthropic.claude-sonnet-5-5` sits under `id`. Beside it are `effort`, itself an object written `{"type": "low"}`, an `inference_geo` member, and `speed` with the value `standard`. These four members together form the top-level `model` field.